**Claude approving its own Cowork actions after a safety check**

For Claude to approve its own actions in Cowork once a safety check has run, the organization must have the relevant permission mode turned on, and switching it off takes that choice away from members. This permission mode is called "Auto". The Claude API's compliance activities record the switch in either direction under the types `org_cowork_auto_mode_enabled` and `org_cowork_auto_mode_disabled`. A request for the activities that turned it on looks like this:

```
GET /v1/compliance/activities?activity_types[]=org_cowork_auto_mode_enabled
```